Searching `PATH` for a browser in a Claude Managed Agents (beta) cloud sandbox will not turn up Chromium, although it is installed at `/opt/pw-browsers/chromium`. The pre-installed Playwright packages, one for Node.js and one for Python's `python3` interpreter, find it anyway, and the agent configures nothing. They rely on an environment variable that the sandbox points at `/opt/pw-browsers`, named `PLAYWRIGHT_BROWSERS_PATH`.